Whether a tool on a Python MCP (Model Context Protocol) server succeeded, and what data it sent back, can be checked in the browser. A developer picks the tool, types its inputs into the form that appears (version 1 places it in the right panel), and runs it. Success status and returned data are then shown by the MCP Inspector, which is built into the Python MCP SDK.